Opus Growth, a Claude marketplace plugin for managing ad accounts by chat, gives new campaigns a starting state that depends on the platform. According to its listing, new campaigns on Google Ads, Meta Ads, Microsoft Advertising and ChatGPT Ads start paused. LinkedIn Ads is handled differently, since campaigns there start as drafts.